**Both subagents and workflows are enabled on my Claude Managed Agents lead. How does it know which one to reach for?**

You tell it in the `system` prompt, and the research example uses volume as the deciding factor. Independent, reading-heavy questions go to spawns of the worker agent, "Web researcher", with one self-contained task per spawn and several in parallel. When there are more questions than a few spawns can cover, the lead starts a workflow run, the mechanism suited to work with many pieces. The relevant part of the prompt, passed to `client.beta.agents.create(...)` in the beta Python SDK:

```python
system=("Plan the work. Delegate each independent, reading-heavy question to Web researcher, "
        "one self-contained task per spawn, several in parallel. When there are more questions "
        "than a few spawns can cover, start a workflow run that gives each to Web researcher.")
```

The same worker handles the questions either way.